**So after setup, I don't have to remember any commands to keep the Semgrep plugin running in Claude Code?**

That's right. Once the Semgrep plugin for Claude Code is set up, it works automatically, and day-to-day use requires no additional commands. Two things happen on their own: a security scan runs in the background on every code change, and Claude receives secure coding guidance with each prompt. The condition is that setup has been completed. After installing the plugin, you configure Semgrep and authenticate your account by running:

```
/semgrep-plugin:setup_semgrep_plugin
```